**Publishing setting for plugins and skills in a Claude organization**

**Publishing** is a setting for Claude Team and Enterprise organizations, found under **Policy** in **Organization settings**. It settles two questions: whether members may publish what they made to the organization, and whether each request to publish waits for review first. One setting governs both skills and plugins. Its possible values are **Requires review**, **Open**, and **Off**.